**Q: What does the sample checklist for the pr-check skill actually look for?**

It covers five items. `pr-check` is an example Claude Code skill in the skills reference of the claude-code-setup plugin, and it reviews a pull request against a bundled `checklist.md`. The sample file reads:

```markdown
## PR Checklist

- [ ] Tests added for new functionality
- [ ] No console.log statements
- [ ] Error handling includes user-facing messages
- [ ] API changes are backwards compatible
- [ ] Database migrations are reversible
```

In plain terms, new functionality should come with tests, console.log calls should be absent, and error handling should include messages for the user. Any API change should stay backwards compatible, and any database migration should be reversible. The skill tells Claude to mark each item ✅ or ❌ and explain the mark.